A team that already has an AI policy on record gets proposed changes built on that policy, while a team with nothing recorded gets a first-cut draft. The deciding signal is whether the `## AI policy commitments` heading of the team's practice profile holds content or is blank. Claude follows this update-or-new rule under policy-starter, the AI usage policy drafting skill in Anthropic's ai-governance-legal plugin from the claude-for-legal GitHub repository.